A platform team reaches Claude Code through Amazon Bedrock, and its lead, Tomasz, watches token usage closely. His developers point at many files in their prompts, and Claude often opens the same unchanged file more than once in a session. He had been asking people to mention fewer files.

Upgrading to Claude Code 2.1.86 (March 27, 2026) addresses this in three ways. The Read tool switched to a compact line-number format and began deduplicating unchanged re-reads, which reduced token usage. Files mentioned with `@` carried less token overhead, because their raw string content was no longer JSON-escaped. The release also removed dynamic content from tool descriptions, which improved the prompt cache hit rate for Bedrock, Vertex and Foundry users. That last improvement was reported for those three platforms specifically, so it covers Tomasz's team.